**Configurations in a measured latency search**

A configuration is one combination of model, effort and thinking tested on an eval to speed up a Claude API workload. The full set is every current-generation Claude model the account can call, larger as well as smaller than the current one, crossed with every effort level that model accepts and with the thinking settings it accepts (on, off, up-front thinking off). All other levers stay at their baseline settings, those of the current setup. Older models enter only if the project runs one now or the user asks.